Sofia builds internal software for an engineering consultancy that uses Claude through Amazon Bedrock. Her Python app fetches tool descriptions from a separate tool-providing server, and her plan is to drop those descriptions unchanged into her requests to Claude. The printed output has names, descriptions and input schemas, so it looks ready to send.

A conversion step is missing. Her server follows MCP, an open standard, and MCP tool definitions do not exactly match what Claude expects on Bedrock. The MCP spec has its own format for tool schemas, which differs slightly from the format that Bedrock requires. The definitions that her MCP client (the component connecting her app to the MCP server) retrieves must be translated before they go to Claude. The project in the Claude Academy course "Claude with Amazon Bedrock" handles this automatically with the `to_bedrock_tools` function in `core/bedrock.py`.